**What the session holds before the redirect to Zoom**

So that the OAuth callback can later reject a forged request and complete the token exchange, two values go into the server-side session first. One is `state`, produced by `crypto.randomBytes(16).toString('hex')` to guard against Cross-Site Request Forgery. The other is the `code_verifier` from the PKCE pair that `generatePKCE()` returns alongside `code_challenge`; PKCE is the defense against authorization code interception.

```javascript
req.session.oauthState = state;
req.session.pkceVerifier = code_verifier;
```

Both assignments happen in the `/auth` route of the state + PKCE example in the partner-built Zoom plugin, part of Anthropic's knowledge-work-plugins GitHub repository.